**I figured a memory store mounted in a Managed Agents session is read-only unless I opt in to writes. Is that how it works?**

It is the other way around. The `access` mode of a mounted memory store defaults to `read_write`. If you want the agent only to read from the store, the mode has to be `read_only`, which mounts the store as a read-only filesystem in the session's container.

Those are the two modes in the beta Managed Agents API. You can check which one applies in the session object's `resources` array, where the field is optional and may also be null. A read-only attachment looks like this, with other fields left out and the ID shortened:

```json
{
  "type": "memory_store",
  "memory_store_id": "memstore_...",
  "access": "read_only"
}
```